**Text editor tool: when to take a backup**

The Claude API text editor tool (`str_replace_based_edit_tool`) calls for backups, meaning saved copies of files, at a specific moment: before changes are made. For important files the rule is firm, and a backup should always exist before Claude's edits are allowed. A natural home for this logic is the set of helper functions that read, write and modify files, which is the first thing an implementation builds. With backup functionality there, the application can recover from mistakes.